Loops and branches are available inside a phase, a named stage of a Claude Managed Agents workflow run (beta). The workflow, a program the session's agent writes to run other agents, can repeat a step there and select its next step according to what an agent returned. For example, it can keep having a draft revised until a review passes or until a set number of rounds has been used up.